A right answer can hide a faulty method or a partial understanding, so a formative check needs a way to see the thinking. Written-response prompts do it by asking outright, with wording such as "Explain how you decided" for grade 6 and "How do you know?" for grade 3. Multiple-choice items do it by tying every wrong choice to a named error. One item at minimum must allow a correct answer by flawed reasoning or surface incomplete understanding. Claude is given these requirements in the `k12-check-for-understanding` skill, part of anthropics/k12-teacher-skills.